While rebuilding the log collector for a language-tutoring service, a developer considers pausing Claude Console's activity recording for two weeks and fetching the missed history once the new collector is ready.

Pausing is possible, but fetching the gap afterwards is not. In a standalone Claude Console organization (one with no parent organization) without Enterprise Frontier Safeguards, an organization admin can turn off the **Compliance API** toggle. Activity that goes unrecorded while the Compliance API is off can't be recovered later, so those two weeks would leave a permanent hole in the history.

The plan that meets the goal is to leave the toggle on and stop only the collector. Recording continues during the rebuild, and the new collector can read those events from the Activity Feed, the Compliance API's record of organization activity, when it is ready.